**How Claude Code cloud sessions are isolated**

A Claude Code cloud session, by default, carries out its shell commands and file edits in an isolated virtual machine that Anthropic manages. Two proxies protect it. A network proxy enforces a default allowlist. A separate proxy keeps your GitHub token outside the sandbox and issues scoped credentials for repository access inside it. Sessions that an organization routes to a self-hosted environment are the exception, since they run on the organization's own infrastructure. Cloud sessions require a Claude subscription.